**Q: I'm the tenant administrator, and a few settings on our Claude for Government Config page say "Locked by Anthropic." Did someone on my team do that, and how do I unlock them?**

Nobody on your team did it, and you can't unlock them yourself. **Locked by Anthropic** means that Anthropic applied the lock at the application level, rather than your own tenant applying it. The label appears on features that are not available in Claude for Government.

Only Anthropic can change or unlock those settings. They differ from the locks your own administrators create by choosing **Must use this value**, which lower levels see marked **Locked by** the level that set them.